Marek wrote a small launcher that starts Claude Code's Remote Control server in a freshly cloned project and redirects its output to a log file. The launcher exits at once with code 1 and leaves this behind:

```text
Error: Workspace not trusted. Please run `claude` in /Users/you/project first to review and accept the workspace trust dialog.
```

Remote Control server mode starts with `claude remote-control`, or its alias `claude rc`. In a directory that hasn't been trusted, the command needs to ask whether to trust it. It can't ask when standard input or standard output isn't a terminal, and Marek's redirection causes exactly that. Piping has the same effect.

He opens a terminal in the project directory, runs `claude`, and accepts the workspace trust dialog. Then he runs the launcher again with its original command.